**Downsides of adding an LLM re-ranking step to search?**

There are two: latency and cost. Re-ranking means passing your merged search results through an LLM such as Claude so that it can reorder them by relevance. Latency goes up because you now wait for an additional LLM call to complete before you have your results. Cost goes up because each search requires an LLM API call. What you gain is accuracy, since an LLM can understand context and intent better than pure similarity scores can. A question about what the engineering team did with an incident, for example, carries an intent that similarity-based ranking may miss.